**I pointed my Claude Enterprise `cost_report` parser at the new cost endpoint and it can't find the buckets. What changed?**

The response shape did. Legacy `usage_report` and `cost_report` give you time buckets, oldest first. Empty buckets are included, each bucket holds no more than its top 100 groups, and `limit` is a number of buckets.

The beta Usage and Cost Analytics API (`/v1/organizations/analytics/usage` and `/v1/organizations/analytics/cost`) returns rows instead, covering every combination that has data and ranked according to `order_by`. A row carries its own `starting_at` and `ending_at`. Its dimensions sit inside `group`, and its metrics sit inside `usage` or `cost`, depending on the endpoint. Here `limit` is a number of rows, so revisit your paging assumptions along with the parser.